Olena wired payment for her company's Claude API bill two weeks ago, yet it is still flagged as overdue. Comparing the numbers, she sees that a colleague rounded the transfer down to a whole dollar, leaving it 12 cents short.

That small gap is the cause. When a Claude API invoice is paid by bank transfer, the payment must match the invoice amount exactly. A payment that is short by even a few cents isn't applied, and the invoice stays past due until the remaining amount arrives. Olena's fix is to send the missing 12 cents. After the full amount is received, the invoice is marked paid automatically, which can take around five business days. She also tells her team to copy the exact amount, cents included, into future transfers.